A payments startup asked Diego, its backend lead, for an agent that designs HTTP APIs on a mid-tier model but can check hard calls with a stronger one. Claude Managed Agents supports this with an advisor, a more capable model listed in the agent's `multiagent` roster and consulted mid-turn. In Python, with `anthropic>=0.121.0` and the `managed-agents-2026-04-01` beta header, one call creates a `claude-sonnet-5-5` working agent with a `claude-opus-5-5` advisor:

```python
import anthropic

client = anthropic.Anthropic()
SYSTEM = (
    "You design HTTP APIs. Consult the advisor tool before "
    "decisions that are expensive to reverse."
)

designer = client.beta.agents.create(
    name="api_designer",
    model={"id": "claude-sonnet-5-5"},
    system=SYSTEM,
    tools=[{"type": "agent_toolset_20260401"}],
    multiagent={
        "type": "coordinator",
        "agents": [{"type": "advisor", "model": "claude-opus-5-5"}],
    },
    betas=["managed-agents-2026-04-01"],
)
```

The working model goes in `model`, and the advisor goes in `multiagent.agents`, not in `tools`. The system prompt tells the working model when to consult. A model pairing that the platform does not allow returns a 400 error from this call.